The staff of a film festival run an AI agent that writes program blurbs. Its instructions and workspace settings exist only inside a one-off Java class that someone ran months ago, and the team would like to review changes to them the way it reviews code.

For Claude Managed Agents, the recommended approach is to define agents and environments as version-controlled files and sync them with the Anthropic CLI, `ant`:

```
ant apply
```

An agent holds the model, system prompt and tools, and the festival's definition of it moves into a file in the repository, next to the environment definition. After an edit is committed, `ant apply` syncs the files to the platform. The CLI thus owns creating and updating. The Java service keeps a narrower job: it passes the stored agent ID to the beta call `client.beta().sessions().create`.